**Q: Can I copy `messages[-3:]` in after the summary exactly as stored?**

Almost. With threshold compaction on the Claude API (beta, header `compact-2026-01-12`), turns that you reinsert after a `compaction` block keep their text and tool blocks untouched. The assistant turn loses its `thinking` and `redacted_thinking` blocks, and it is dropped entirely if that leaves it empty. In Python:

```python
preserved_messages = []
for message in messages[-3:]:
    if message["role"] == "assistant":
        content = [
            block for block in message["content"]
            if block.type not in ("thinking", "redacted_thinking")
        ]
        message = {**message, "content": content}
    if message["content"]:
        preserved_messages.append(message)
```

The thinking blocks go because Claude wrote them with the full history present. On models with preserved thinking, they fail the prefix check once a summary replaces that history, which can cause a 400 error.